**Retry every failed event send, right?**

*My Python client for Claude Managed Agents (beta) retries `sessions.events.send` forever on any error. A colleague says that's wrong. Is it?*

Your colleague is right. Anthropic's reference tool loop (Python 3.11+, `anthropic` 2.19.0+) sorts an `APIError` into three groups. A 401 or 403 is re-raised. Any other status below 500, apart from 408, 409 and 429, drops the send, since retrying can't change an answer such as an archived session. The rest (408, 409, 429, 5xx, and errors with no status code, counted as 500) retry every 10 seconds until the send succeeds.

```python
while True:
    try:
        await sessions.events.send(session.id, events=[event])
        return
    except APIError as error:
        status = getattr(error, "status_code", None) or 500
        if status in (401, 403):
            raise
        if status < 500 and status not in (408, 409, 429):
            return
        await asyncio.sleep(10)
```

`sessions` is `AsyncAnthropic(max_retries=10).beta.sessions`.